An engineering consultancy on Claude Enterprise already pulls transcripts of its staff's coding sessions into an internal search tool. Colleagues now also use Claude in Outlook and Excel, and the developer assumes that those sessions will need a new credential.

The existing one is enough. On August 26, 2026, the Compliance API's local session endpoints, which return sessions run on users' machines, began to also return transcripts of Claude Science sessions and of Claude for Microsoft 365 sessions in Excel, PowerPoint, Word, and Outlook. They were read with the existing Compliance Access Key and the `read:compliance_user_data` scope. `GET /v1/compliance/apps/sessions/local` lists the sessions.

Status differed by product. The session endpoints left beta that day for Cowork and Claude Code sessions, while the Claude Science and Microsoft 365 additions were in beta for Claude Enterprise organizations.